`sandbox_egress_restricted` is an error code that the Add RBAC Group Member endpoint of the Claude API can return, and it comes with HTTP status 403. The code is the value of `error.details.error_code` in the response body. Add RBAC Group Member is the beta endpoint that adds a User to an RBAC Group, and it is available to Claude Enterprise organizations only.